**Q: I'd like to show a teammate's name and role in an internal dashboard. Will looking them up through the Claude API give me those?**

Both appear in the example response for Get User, the beta organization endpoint at `GET /v1/organizations/users/{user_id}`. That example, a 200 response, is a JSON object with six fields: `id`, `added_at`, `email`, `name`, `role` and `type`.

```json
{
  "id": "user_01WxYzAbCdEfGhJkMnPqRsTu",
  "added_at": "2024-10-30T23:58:27.427722Z",
  "email": "user@example.com",
  "name": "Jane Doe",
  "role": "admin",
  "type": "user"
}
```

For your dashboard, read `name` and `role` at the top level of the object. The type that the endpoint returns is called `BetaOrganizationUser`.